**Shrinking the allowance as the budget runs down**

To cap spending, a Java service that writes wedding-speech drafts with `claude-sonnet-5` lowers the output limit each time it continues an unfinished draft. It uses Resumable Messages (beta, header `resumption-2026-10-08`), where a follow-up request sends a resumption token to continue a stopped turn, and `max_tokens` is normally among the fields such a request may change.

This service runs on Claude Models on Google Cloud (Google managed) with prompt caching. For that combination, the Python, Go, Java, and PHP SDKs should keep the limit the same for the whole turn, in place of ordering request fields. The developer picks one value at the start and reuses it on every continuation.

| SDK | Setting to hold constant |
|---|---|
| Python | `max_tokens` |
| Go | `MaxTokens` |
| Java | `.maxTokens()` |
| PHP | `maxTokens` |